**`prompt-audit` or `cost-optimize`: do I need both?**

*I want a smaller Claude API bill and found two `/claude-api` subcommands that seem to overlap.*

For a smaller bill, choose `cost-optimize`. The `prompt-audit` subcommand looks only at the prompt surface, which means your prompts, skills and tool descriptions. The `cost-optimize` subcommand is the whole cost pass over request shape, caching, loop structure, output, batching, effort and model. It runs the prompt audit itself, as one sub-lever of input hygiene, the free-win work on input tokens. The overlap you noticed is therefore containment: the audit is a part of the larger workflow. Reach for `prompt-audit` by itself when the prompt surface is all you want examined.